An HTTPS redirect URI that opens the app is the option for mobile apps completing Sign in with Claude (beta) on the device, while desktop and CLI apps can use a local redirect URI. The redirect URI is where the browser is sent with the one-time code after approval, and the kind of app determines it. The mobile option needs server-side handling: when the URI loads in a browser instead of opening the app, the server at that address must discard the code and redirect to an error page.